A team lead uses agent teams in Claude Code and switched on Code Mode some time ago. One morning after an update, his sessions with teams enabled start in Code Mode, although he changed nothing that day. A teammate who also uses teams asks whether she can have both features too.

Claude Code 2.1.326 (November 16, 2026) accounts for both questions. It added support for turning on Code Mode while agent teams are enabled, so the teammate can turn Code Mode on without disabling teams.

For people who had already turned Code Mode on, like the team lead, sessions with teams on began starting in Code Mode from that release. His earlier choice simply started to apply to those sessions. Running `claude --version` shows whether an installation is at 2.1.326 or later.